**How to Audit Baseline Grading Before Hill-Climbing a Claude App**

Hill-climbing is the cycle of running a fixed eval against a Claude-powered app, making a change and re-running. Every round trusts the grades, so audit them on the baseline before round 1.

**Step 1: Read the worst cases.** Pick a handful of the lowest-scoring baseline cases. For each, read three things side by side: the model's actual output, the reasoning of the judge that graded it, and the expected value (the ground truth). Ask whether the judge graded fairly and whether the ground truth is correct. If the rubric or expected value is wrong, each round will chase a harness fix for what is really a measurement error.

**Step 2: Repair and re-grade in place.** On finding a bad rubric or bad ground truth, correct it and run the judge again over the stored transcripts. The model does not need to be re-run, because the outputs are already saved and only their grading changes.

**Step 3: Triage all the zeros.** Step 1 samples a few cases, but this step covers every case that scored zero. Open the runner's per-case error field or errors sidecar and label each case as a harness error or a grader verdict. Exclude the harness errors from the scored denominator.

**Step 4: Recompute the headline number.** Calculate the figure you will report directly from the per-instance values in `results.jsonl`, the per-case results file. An aggregate field in a manifest is not a safe substitute, since a mean-vs-sum mixup or a similar aggregation slip can yield a spectacular result that isn't real.